Priya runs IT for a freight company and wants to control the add-ons its developers attach to Claude Code. She needs to know where the controls go.

They belong to `sec-default`, the built-in mod that is Claude Code's security default for organizations. A mod is a plugin whose behaviour lives in a hooks module. `sec-default` takes four administrator options: `allowManagedModsOnly`, `forceHotReloadPrompt`, `allowModsToOverrideDenyRules` and `allowModsToWriteUserSettings`.

Priya sets them in managed settings, under the plugin's own `pluginConfigs` entry. The key is `cc-plugin-sec-default@builtin`, the id the CLI builds the plugin in under, and the values sit in its `options` object. To let only the company's deployed mods and the built-in ones load, she writes:

```json
{
  "pluginConfigs": {
    "cc-plugin-sec-default@builtin": {
      "options": { "allowManagedModsOnly": true }
    }
  }
}
```

The other three options go in the same `options` object.